Three scopes grant permission to read a Plugin version through the Claude API in a Claude Enterprise organization. `read:plugins` and `read:org_audit` each work on an Admin API key, and either one is enough. `read:compliance_org_data` works on a Compliance Access Key, but it is not accepted unless the Compliance API is enabled at the time. These are the accepted credentials of the Plugins API's Get Plugin Version endpoint, `GET /v1/organizations/plugins/{plugin_id}/versions/{version}`.